**Is a project ID needed to fetch a project document through the Compliance API?**

*Question:* I assumed the URL would be nested, something with the project ID first and then the document ID. Which project ID do I pass when retrieving a document with the Claude Compliance API?

*Answer:* None. The path for retrieving a project document is `GET /v1/compliance/apps/projects/documents/{document_id}`, and a project ID appears nowhere in it. Its only path parameter is `document_id`, a string. The value is the document's tagged ID, which looks like `claude_proj_doc_abc123`. A request for that example document would go to:

```
https://api.anthropic.com/v1/compliance/apps/projects/documents/claude_proj_doc_abc123
```

So the document ID alone identifies what you want to read.